"Days 1, 8, and 15 of each 21-day cycle" is the sample wording for an administration schedule, which names the days within a cycle on which a study drug is given. Alongside that schedule, each route gets its own details: line flushing, pump requirements, rate or duration and preparation for IV infusions; meal timing and swallowing directions (with water, do not crush) for drugs taken by mouth; and needle specifications, site rotation and technique for subcutaneous injections. Claude is asked for all of this by the Step 3 intervention subskill of the clinical-trial-protocol skill in Anthropic's anthropics/healthcare GitHub repository.